`bundleResPath`, `appGroupId` and `replaykitBundleIdentifier` are three optional init (initialization) fields that the Zoom Meeting SDK React Native wrapper supports, as reported in the iOS setup notes of the partner-built Zoom plugin for Claude. The notes, found in the anthropics/knowledge-work-plugins repository, list them among things observed in the package's sample project:

```
bundleResPath
appGroupId
replaykitBundleIdentifier
```

The notes describe the fields as relevant for a custom resource path and for screen-share style setups.